**Annotated listing: what drops out of the second request on a message thread**

The Python listing below makes two Messages API calls to `claude-fable-5-2` using message threads, a beta feature in which the server briefly holds the conversation.

```python
import anthropic

client = anthropic.Anthropic()

opening = client.beta.messages.create(
    model="claude-fable-5-2",
    max_tokens=1024,
    system="You edit short fiction. Be direct.",
    messages=[{"role": "user", "content": "Suggest a title for a lighthouse story."}],
    thread={"type": "create"},
    betas=["message-threads-2026-08-12"],
)

follow_up = client.beta.messages.create(
    model="claude-fable-5-2",
    max_tokens=1024,
    messages=[{"role": "user", "content": "Now make it shorter."}],
    thread={"type": "continue", "previous_message_id": opening.id},
    betas=["message-threads-2026-08-12"],
)
```

1. `{"type": "create"}` marks the request that carries everything: the full conversation, `system`, and `tools` if you have any.
2. The second call uses the `continue` form, and its `messages` list has one entry. The earlier exchange, Claude's reply included, was stored under `opening.id`.
3. `system` is missing from the second call on purpose. The thread retains the `system` and `tools` values from the create request, and sending either on a continue request returns a 400 error. They return only when you replay the conversation in a new create request.
4. A third call would point at `follow_up.id`, since each turn uses the newest response `id`.

The omissions are where the gain comes from. With no thread, the second call would upload the whole conversation, and the API would validate and tokenize all of it once more. On a thread, most of that work covers only the new turn, so requests are smaller and time to first token holds lower and steadier as the conversation grows.

Other Fable and Mythos models with support are `claude-fable-5-1`, `claude-fable-5`, `claude-mythos-5-2`, `claude-mythos-5-1`, `claude-mythos-5` and `claude-mythos-preview`.